Two colleagues at a bookshop chain both say they "log in to Anthropic" to get coding help in the terminal, yet Tomás can reach features that Helen cannot. Neither of them uses a cloud provider.

Claude Code treats their logins as two separate options. The Claude subscription option means signing in with a claude.ai account on the Pro, Max, Ultra, Team, or Enterprise plan. The Anthropic Console option means authenticating with an Anthropic API key, or signing in to a Console account without a key. Tomás has a claude.ai Max account, so he is on a subscription. Helen signs in to her Console account, so she is on the Console option even though she never handled a key. Since authentication decides which features Claude Code can reach, Helen should read availability under Anthropic Console and Tomás under Claude subscription.